"Can you put a note on the consultant's fees, and a short answer underneath it?" a procurement officer asks Claude. Her Word contract has already been extracted into a folder called `unpacked/`.

The docx skill in Anthropic's anthropics/skills repository covers both steps with its comment helper, `scripts/comment.py`. For an unpacked document, the command takes the directory and then the comment text in quotes: `python scripts/comment.py unpacked/ "<comment text>"`. To attach a comment to an earlier one, the `--parent` option gives the ID of the parent comment. The skill shows the two calls together:

```bash
python scripts/comment.py unpacked/ "Fees & expenses cap is too low"
python scripts/comment.py unpacked/ "Agreed" --parent 0
```

In the second line, the comment "Agreed" names comment `0` as its parent. The skill prefers this directory form when Claude is also placing comment markers in `word/document.xml`.